A finance lecturer is designing an exercise in which students compare summary sheets at different levels, from one firm up to a whole economy. She wants to know exactly which such sheets her class could draw on through Claude.

Bigdata.com's Claude marketplace listing names six tools for tearsheets, the summary sheets she has in mind:

- `bigdata_company_tearsheet`
- `bigdata_country_tearsheet`
- `bigdata_etf_tearsheet`
- `bigdata_market_tearsheet`
- `bigdata_portfolio_tearsheet`
- `bigdata_sentiment_tearsheet`

Each name states its subject: company, country, ETF, market, portfolio or sentiment. All six begin with `bigdata_` and end with `_tearsheet`. For an exercise that moves from a firm to an economy, the company, market and country tools match her levels, while the ETF, portfolio and sentiment tools give her three further subjects to assign.